Guild leaders in an online game choose the name of their guild's helper agent, and gamer-style names such as `@NightOwls` are common. The studio's script drops each name into a JSON body for the `ant` CLI, Anthropic's shell client for the Claude API.

That can leak a local file. In a stdin body, `ant` treats a string that begins with `@` as a file reference and sends the file it names. A player who enters `@./deploy.sh` could get that file sent in place of a name.

Whenever a body can hold text you don't control, escape a leading `@` in its strings. In JSON the escape is written `\\@`:

```sh
ant beta:agents create <<'JSON'
{"name": "\\@NightOwls", "model": "claude-opus-5-6"}
JSON
```

The script should apply this to every player-supplied string that starts with `@`.